The Model Context Protocol (MCP) is the standard that powers Claude's connectors, the links between Claude and outside tools. MCP is open and universal, and it can be pictured as "USB-C for AI": it gives Claude a single, consistent interface for connecting to many different applications. Because the standard is open, developers can build a connector for any tool, and those connectors work with Claude.